The camel case converter that names class-based tools in the Anthropic Java SDK adds an underscore before an uppercase letter in just two situations. The first is when a lowercase letter precedes it, like the `J` in `ParseJSON`, which becomes `parse_json`. The second is when it has an uppercase letter before it and a lowercase letter after it, like the `P` in `MyJSONParser`, which becomes `my_json_parser`. Any other position gets no underscore, including one after a digit, as with the `U` in `S3Upload` (`s3upload`).